# Troubleshooting: "Installs code in a way the directory can’t check"

**Symptom.** The Claude plugin directory's scan, which runs after submission, reports **Installs code in a way the directory can’t check**.

**Who is refused.** For an organization with Verified status, the scan refuses a new plugin with one of the problems below, and also an update that introduces one. Anything already in the live version can stay.

**Background.** Hooks, `` !`…` `` lines in skills, and scripts, including scripts that start a server, need a lockfile in addition to an exact version.

**Match the named problem to its fix:**

1. *An npm package is run or installed*, as in `npx <package>@1.2.3` or `npm install <package>`. Run this in the plugin folder's root:

   ```bash
   npm install --save-exact --save-prod <package>@1.2.3
   ```

   Commit `package.json` and `package-lock.json`, delete install commands, and call `npx -y <package>@1.2.3`. A tool in the user's own project is called with `npx --no-install <tool>`.
2. *A file is run with `bun` or `deno`.* Both can download the file's imports. Switch to `bun --no-install` or `node`.
3. *Code is fetched another way*, such as `brew install` or `git clone`. Delete the command, then ship the code in the plugin or have the README ask people to install it.
4. *Package manager settings are changed*, as with `npm config set`. Delete the command.
5. *A file inside the plugin's `node_modules` is named.* Copy that file into the plugin, or use `npx -y <package>@1.2.3` at the version in `package-lock.json`.
6. *The lockfile can't be checked*, a server's lockfile included. Causes include a Git source, `overrides`, `workspaces`, a second lockfile, or an `.npmrc`. Bring it in line with the directory's lockfile rules.
7. *A text file can't be read.* Remove it, or save it as UTF-8 under 4 MiB.